An IT manager is drafting a comparison of the ways her developers could connect Claude Code, with a note under each option about what it rules out. One option routes every request through the company's existing relay server, which already handles other model traffic.

That option is an LLM gateway, a server that receives Claude Code's requests and forwards them to the upstream provider. One limit belongs in her note: Claude Code sessions that go through a gateway aren't eligible for the HIPAA configuration. Eligibility depends on how developers sign in and connect, and connecting through a gateway is not one of the eligible methods. Implementing the endpoints and forwarding the required headers makes a gateway compatible with Claude Code, but its sessions remain ineligible. She marks the gateway option as not eligible for the HIPAA configuration.